**Q: What problem does Klaviyo say Claude solves for the brands on its platform?**

Klaviyo frames it as a gap between the data that brands hold and what their teams can do with it. In its testimonial in Anthropic's article "Building commerce agents with Claude," Klaviyo said every brand on its platform "sits on more customer data and decisions than any team could act on by hand." Claude closes that gap, according to Klaviyo, by turning consumer preferences and performance data into the insights, campaigns and personalization that drive revenue. Klaviyo gave this as the reason it keeps building with Anthropic: agents do complex analysis, design and decision making, while businesses focus on their customers.